When should a loop over raw HTTP results from the Claude Enterprise Spend Limits API stop? It stops when the response's cursor is `null`. Until then, each cursor goes unmodified into the `page` parameter of the next call, which returns as many as `limit` more rows. The pattern covers both `GET /v1/organizations/spend_limit_increase_requests` and `GET /v1/organizations/spend_limits/effective`. The opaque cursor itself is returned in `next_page`.